# Design note: where security lives when hosting a Claude Agent SDK agent

The Claude Cookbook recipe "Hosting your agent" ships one container image for a Python Claude Agent SDK agent and runs it on Docker (tier 1), Modal (tier 2) and Kubernetes (tier 3). Inside the container, `server.py` provides the HTTP interface. This note records how access is controlled at each tier.

**Default assumption.** Tiers 1 and 3 expect an authenticating gateway to sit in front of the agent, so `server.py` leaves caller authentication out.

**The Modal exception.** Tier 2 has a public URL and no gateway. Its deploy script, `modal_app.py`, creates a token for each deploy and passes it in as a secret:

```python
auth_token = secrets.token_urlsafe(32)
# in the secrets list of modal.Sandbox.create(...):
modal.Secret.from_dict({"AGENT_AUTH_TOKEN": auth_token})
```

That bearer token is the sole gate on the URL, so the pair should not be shared.

**How one image serves all three.** The check in `server.py` is conditional: it enforces the token only if the `AGENT_AUTH_TOKEN` environment variable is set. Adding the token for Modal therefore changes nothing for Docker or Kubernetes.

**Inbound control on Kubernetes.** The tier 3 gateway supplies the missing auth. It authenticates each caller and forwards only the `session_id`s that the caller owns. A session, meaning one conversation, belongs to the tenant that created it, and a request for it that carries a different tenant's bearer token is answered with a 403.

**Outbound control on Kubernetes.** Tier 3 also restricts what the agent can contact. A NetworkPolicy combined with an allowlisting proxy locks down egress, so an agent that falls to prompt injection can reach api.anthropic.com and no other destination.